A weather dashboard team has a script that watches their agent server's logs and marks a task as finished when a push looks successful. One day a task is marked finished, yet the reviewer finds no new commits on the branch.

The script trusted the wrong signal. On self-hosted Claude Managed Agents, the server writes a `git push ref` log line, and that line can show an `outcome` of `ok` for a push that the Git host rejected. The log entry alone doesn't prove that the work arrived.

To confirm a push, check the branch on the Git host before treating the agent's work as saved. The team changes its process so that a task counts as finished only once the expected commits are visible on that branch.